The "Claude Code and Cowork (local mode)" HIPAA configuration for Claude Enterprise organizations places chat, Claude Code (local mode), and Cowork (local mode) under the Business Associate Agreement (BAA) with Anthropic. Five features are not available in it: unified Claude (chat and Cowork in one experience), Claude Code cloud sessions, scheduled tasks in the cloud, Remote Control, and Cowork in the cloud. The unified HIPAA configuration adds coverage for the first four once an Owner has them turned on. Cowork in the cloud stays unavailable under both configurations.